# MCP Apps working group

The Apps working group is one of the active working groups of the Model Context Protocol (MCP). Its focus is the official extension for interactive user interfaces over MCP. Three people lead it: Ido Salomon (GitHub `idosal`), Liad Yosef (`liady`), and Olivier Chafik (`ochafik`). The group's Discord channel is `#mcp-apps-wg`.